**Tool runner (SDK): not an option for async calls**

The tool runner is part of the Claude SDKs, and it is one of the features that are not available with async tools. Async tools let a call stay running while the conversation goes on, with its result sent later. An application that uses them calls the Messages API directly instead. The developer builds an async tool loop of their own, which sends the requests and supplies the results.